Lucía's bike shop keeps stock counts in its own system, and she wants the agent that answers customer questions to be able to ask how many of a part remain. Her developer has to describe that lookup to the agent.

In the Anthropic Terraform provider's `anthropic_beta_agent` resource, which defines a Claude Managed Agents agent, this is a custom tool under `tools.custom`. It has four optional attributes: `name`, `description`, `input_schema` and `permission_policy`. The `description` is shown to the agent to help it decide when to use the tool. The `input_schema` is a String holding the JSON Schema of the expected input parameters, so the JSON goes inside quotes:

```terraform
tools = [{
  custom = {
    name              = "check_stock"
    description       = "Returns how many units of a part are in stock."
    input_schema      = "{\"type\":\"object\",\"properties\":{\"part\":{\"type\":\"string\"}}}"
    permission_policy = { always_allow = {} }
  }
}]
```